An ordinary repository mount is all it takes to hand GitHub-hosted skills (folders of instructions under the root `.claude/skills`) to a Claude Managed Agents session, a beta feature. In the Python SDK you pass an agent ID, an environment ID and a `resources` list to `client.beta.sessions.create`, with one list entry typed `github_repository`. The example leaves out `mount_path`, so a repository named `billing` is placed at `/workspace/billing`, following the default `/workspace/<repo-name>`. Use a cloud sandbox, keep `read` enabled, and pick a trusted repository, because no review step checks these skills.

```python
session = client.beta.sessions.create(
    agent=agent.id,
    environment_id=environment.id,
    resources=[
        {
            "type": "github_repository",
            "url": "https://github.com/org/billing",
            "authorization_token": "ghp_your_github_token",
        },
    ],
)
```